Priya leads platform engineering at a logistics company. Whenever a new product team forms, she wants her Go provisioning tool to create a separate workspace for it in the company's Anthropic organization and to look that workspace up later by ID.

The Anthropic Go SDK (anthropic-sdk-go) handles both steps through `client.Organization.Workspaces`. `New` takes an `anthropic.OrganizationWorkspaceNewParams` body and sends POST /v1/organizations/workspaces. `Get` takes the workspace ID as a plain string, with no params value, and sends GET /v1/organizations/workspaces/{workspace_id}. Each call returns `(*anthropic.Workspace, error)`, so one helper in her tool can process either result.

```go
var body anthropic.OrganizationWorkspaceNewParams // describe the new workspace here
created, err := client.Organization.Workspaces.New(ctx, body)
if err != nil {
	return err
}

fetched, err := client.Organization.Workspaces.Get(ctx, workspaceID)
```